Claude's web fetch tool, which retrieves the full content of webpages and PDF documents, is billed only through tokens on the Claude API. Calling it adds no charge of its own. Fetched content that becomes part of the conversation context is paid for at standard token costs, and nothing else is added. Web fetch calls made through the Message Batches API are priced the same as those in regular Messages API requests.